A contractor's build pipeline at a logistics firm no longer needs access to the staging workspace, and Priya, who administers the organization, wants to take that machine identity out of it from a script. She has the service account's ID and the workspace's ID in a spreadsheet.

The Claude API has an endpoint for this job, called Remove Workspace From Service Account. It removes a service account from a workspace, and it is called with the DELETE method on this path:

```
DELETE /v1/organizations/service_accounts/{service_account_id}/workspaces/{workspace_id}
```

Priya substitutes the two IDs into the path and sends the request to `https://api.anthropic.com`. She authenticates with an OAuth access token that has the `org:admin` scope, since Admin API keys are not accepted here. The workspace must not be archived, because archived workspaces return 400.